The usual first build for LLM content moderation, according to Anthropic's cookbook "Content policy enforcement with Claude", puts the entire policy document in a prompt, appends the content and asks for a verdict. The cookbook calls this a fine prototype that works in a demo, but says that at production volume it runs into all three review constraints: consistency, explainability and safe policy change. The same content can get different verdicts on different runs. A rejection is explained by generated prose that no reviewer can check line by line. A policy change is just a prompt edit, with nothing to review, diff or roll back.